To keep old conversations from piling up on staff laptops, an administrator set `chatSessionRetentionDays` in Claude Desktop on a third-party platform (3P) some time ago. Now that messages from the home screen begin as tasks, she wonders whether that one setting still reaches them.

With Unified Claude, the feature that puts chats and tasks in a single **Claude** tab, she should set `taskSessionRetentionDays` as well. That key governs the automatic deletion of idle sessions for every task, including new conversations that start as tasks.

The key's name depends on her setup. On a Claude apps gateway, she uses the earlier name, `coworkSessionRetentionDays`. The earlier name is also the one to use for versions before Claude Desktop 19.28495.0. In other cases, `taskSessionRetentionDays` is the right name.